**What is this warning filling my logs?**

```text
Anthropic: ANTHROPIC_API_KEY and ANTHROPIC_AUTH_TOKEN are both set. Using ANTHROPIC_API_KEY.
```

*It shows up on every PHP web request, and once in our Ruby worker.*

Anthropic's PHP and Ruby SDK releases for Claude API version `2026-10-21` emit it when you pass no credential and both environment variables are set. The client picks the key and drops the token: the PHP `authToken` property is empty, and `client.auth_token` is `nil` in Ruby.

Each SDK warns once per process. PHP writes through `error_log()`, and on a web server once per process amounts to once per request, which explains the volume. Ruby prints to standard error using `Kernel#warn`. Unset whichever variable you don't use and the message stops.